`compact-2026-09-04` is the beta header for compaction on demand on the Claude API, and `compaction` is its parameter, set at the top level of the request. Compaction on demand is the beta feature in which the application sends a request for Claude to summarize older turns on the server. The other kind, compaction at a token threshold, has a different beta header.